**The `slack` and `type` fields in Claude Tag API objects**

`slack` is the JSON field where a Claude Tag API object carries Slack's own identifiers. On a channel object, whose `type` is `slack_channel`, it contains `workspace_id` and `channel_id`. On a workspace object, whose `type` is `slack_workspace`, it contains `workspace_id` alone. Both objects have the same set of fields: IDs, settings with their sources, the time of setup and the time of the last change. The API is in beta for Claude Enterprise organizations only.